**Worked example: a read-only Gmail build through Zapier**

Suppose an owner using Anthropic's small-business plugin approves a scope that only looks up messages, and suppose the build goes through the Zapier MCP server. The plugin's build-connector skill would direct Claude as follows.

**Finding the app.** Claude calls `discover_zapier_actions` with the exact product name and reads back the read/write/search action totals and the category. It copies the app identifier, `selected_api`, verbatim from the result. Gmail shows why guessing fails: by Zapier's own example the value is `GoogleMailV2CLIAPI`, not `GmailCLIAPI`. Had nothing come back, the app would not be on Zapier.

**Choosing the action.** The choice starts from the scope, not from the app page. The rule is one search or read action plus the fewest write actions that deliver exactly what was defined, which here means no writes. Claude checks the action's fields before promising anything, and a needed field that the action doesn't return is raised with the owner before building. If the app lacked the needed action, Claude would say plainly why it is not a match and continue with `discovery.md`, section 3.

**Enabling.** Once the account is connected, Claude calls `enable_zapier_action` with `selected_api`, the chosen action and `app_display_name`, so confirmations read "Gmail" instead of a raw API ID.

**Trimming.** The skill warns that enabling does not behave like a menu. Asking for one "find" action may enable four, and a call naming no action turns on everything the app has, including delete, send-email and raw API request. Claude therefore calls `inspect_zapier_actions` to see what is actually on, then `disable_zapier_action` for each action outside the scope, until the list matches the approval exactly.